The founder of a podcast-transcript search tool wants Claude charges to come through AWS Marketplace and would like Anthropic itself to run the service. Searching for options turns up two similar-sounding products on AWS, and it is unclear which one matches.

Claude Platform on AWS is the match. It is the Anthropic-operated alternative on AWS, and it is billed through AWS Marketplace.

The other product, Claude in Amazon Bedrock, differs in who operates it. It serves the Messages API at `/anthropic/v1/messages` on the `bedrock-mantle` endpoint, which runs on AWS-managed infrastructure, and Anthropic personnel have no access to that inference infrastructure. Its authentication, billing and security boundaries are AWS-native.

The deciding question for the founder is the operator. Wanting Anthropic to operate the service points to Claude Platform on AWS, while wanting AWS-managed inference points to Claude in Amazon Bedrock.